`resolveSettings()` in the Claude Agent SDK for TypeScript re-reads registry policy on Windows at an interval while no such policy is set. Version 0.3.328 changed that interval to every 6 hours; it had been every 30 minutes. The change was specific to Windows and to the state in which no registry policy is set.